**Q: To forecast monthly Claude API spend, can I multiply the cost of a median task by our task count? Nearly all our runs succeed.**

That will probably understate the bill, because a few hard tasks can take a large share of the budget even when nothing fails. Anthropic ranked the 20 problems of a WideSearch benchmark run by cost: the two most expensive accounted for 43% of total spend, while the cheapest ten together accounted for only 10%. The median problem in that run says little about where the money went.

The same skew should shape how you pick a model. Compare Claude models on the hardest tenth of your tasks (the tail of the workload), and price that tail. Results on the typical task miss the part of the workload where spend concentrates.